Owen manages a library's reference-desk assistant and has a stack of invented patron questions, but no model replies to go with them. Typing out every ideal reply looks slow. The Claude Cookbook recipe "Generate synthetic test data for your prompt template" (August 2024), a Python notebook that uses the Claude API, calls these ideal replies golden answers and names two ways to get them. Owen can write them himself from scratch, or he can have Claude write an answer and then edit it to taste. On the second route, Claude supplies the draft and Owen makes the changes he wants. Once the golden answers are ready, he places each synthetic test case and its answer in his prompt as multishot examples, meaning several sample input and output pairs for Claude to follow.